**Q: My plugin works fine in Claude Code, but it won't install for teammates on claude.ai or in Cowork. It has a few helper scripts in `bin/`. Related?**

Yes, that folder blocks the install. claude.ai and Cowork don't install any plugin that has a top-level `bin/` directory. Pushing it out as an admin doesn't get around this: the rule also covers plugins distributed through claude.ai organization settings. In Claude Code, `bin/` at the plugin root puts executables on the Bash tool's `PATH` while the plugin is enabled, which explains why it works for you there. A plugin meant for claude.ai or Cowork users must not have `bin/` at its top level.